`MessageBatch.processingStatus()` in the Anthropic Java SDK reports the processing state of a Claude Message Batches API batch. Its return type is a class, not a Java enum, and for that reason comparisons use `equals`:

```java
boolean ended = batch.processingStatus().equals(MessageBatch.ProcessingStatus.ENDED);
```

`batch` is a `MessageBatch`, the object that the SDK returns when a batch is created or retrieved, and `ENDED` is the value that a polling loop waits for.